**`CLAUDE_CODE_DISABLE_NONESSENTIAL_TRAFFIC` and the missing-source check**

`CLAUDE_CODE_DISABLE_NONESSENTIAL_TRAFFIC` turns off a background check that Claude Code 2.1.359 added on January 5, 2027. The check ran in interactive sessions with auto-update on. When the source of a skill, plugin or marketplace was no longer available, it asked whether to keep or delete that item. To do this it contacted each source's host, and for private repositories it could use your git login.